**How "all geos allowed" looks in Terraform**

When an Anthropic Workspace allows every inference geo, the API expresses this with the value "unrestricted". In the Anthropic Terraform provider (`anthropics/anthropic`) the matching attribute is typed as a list of strings, so that setting shows up as a list with a single element, `["unrestricted"]`. The attribute in question lists the permitted inference geo values and is named `data_residency.allowed_inference_geos`, read from the `anthropic_beta_workspace` data source.

```hcl
data "anthropic_beta_workspace" "ws" {
  workspace_id = var.workspace_id
}

locals {
  all_geos = contains(data.anthropic_beta_workspace.ws.data_residency.allowed_inference_geos, "unrestricted")
}
```